Claude Tag sessions have Slack tools, which are the MCP servers that the session uses to read the Slack thread and post its replies. Under Claude Code's MCP policy, these servers skip the allowlist check. They load with no entry in `allowedMcpServers`, the setting that otherwise names which MCP servers are permitted. An administrator who sets an allowlist doesn't need to add a `serverUrl`, `serverCommand` or `serverName` entry for them.